**`row.group.actor` in Python per-user cost rows**

`row.group.actor` is where the Python SDK exposes the identity on Usage and Cost Analytics API (beta) cost rows grouped by `actor`. It takes over from `row.actor` on the legacy Claude Enterprise `user_cost_report.list` call, just as `row.cost.amount` takes over from `row.amount`. Check it for `None` and for its type before reading `user_id`. This request also splits cost by product:

```python
client = anthropic.Anthropic()

rows = client.beta.organization.analytics.cost.list(
    starting_at="2026-09-01T00:00:00Z",
    ending_at="2026-10-01T00:00:00Z",
    actor_types=["user_actor"],
    group_by=["actor", "product"],
    limit=100,
)

for row in rows:
    actor = row.group.actor
    if actor is not None and actor.type == "user_actor":
        print(f"{actor.user_id} {row.group.product}: {row.cost.amount}")
```